# Deleting a telemetry destination in the Claude API

In the Claude API, a telemetry destination is a place to which the API sends spans, the units of telemetry it exports for an organization's workspaces. Each destination has a workspace list, which names the workspaces it covers. When an organization no longer wants a destination, it removes it with the Delete a Telemetry Destination endpoint, one of the beta organization endpoints:

```
DELETE /v1/organizations/telemetry_destinations/{destination_id}
```

The request identifies its target with a single path parameter. `destination_id` is a string containing the destination's ID, and these IDs have the form `tdst_...`. The call removes two things together: the destination itself and its workspace list.

The effect on span delivery is limited to the deleted destination. The API stops sending spans there, while the workspaces that the destination covered keep sending their spans to any other destinations that cover them. Suppose an organization has two destinations, A and B, and one workspace appears on both workspace lists. After A is deleted, A receives nothing more, and B goes on receiving that workspace's spans.

Deletion is permanent. Once a destination has been deleted, it can't be read, it can't be listed, and it can't be restored. Because the workspace list goes with it, an administrator who might want to know later which workspaces the destination covered should note them before making the call, and should check that the `tdst_...` ID in the path belongs to the intended destination.